**Who made this plugin, and has anyone checked?**

The manager of a small travel agency is thinking of recommending a tool that helps people locate the chip in their identity documents. Before she mentions it to her staff, she wants to know who is behind it and whether anyone has confirmed who they are.

The Claude marketplace listing for the Superpass plugin answers both questions. Its "Made by" line names the maker as "system operator". Its "Developer tier" line shows Verified. The marketplace explains the label in one sentence: "Verified plugins come from developers whose identity Anthropic has verified."

So the manager can tell her staff two things. Superpass comes from a developer listed as system operator, and Anthropic has verified that developer's identity. The sentence defining the tier speaks of the developer's identity, which is the point she wanted checked.